**Ten minutes for tool hooks, and warnings for rules that can't be reached**

Ten minutes replaced 60 seconds as the time a Claude Code tool hook is allowed to execute before it times out. Alongside that change came detection for unreachable permission rules: a user sees a warning after saving rules, or in `/doctor`, showing where each rule came from and offering actionable fix guidance. The release that brought both changes was Claude Code 2.1.3.